**Worked example: from doubtful conversions to a test with Google Ads Optimizer**

Consider a hypothetical marketer who suspects that a Google Ads account is counting some conversions twice. She adds Google Ads Optimizer, the Claude marketplace plugin made by Automations.app. According to its listing, the plugin audits campaigns, validates conversion tracking and prioritizes profitable improvements, working from exports or authorized read-only reports. She supplies exports from the account. The order of work below is her own choice.

Her first concern is measurement, so she begins with `google-ads-conversion-qa`. Duplicate actions are among the problems that this skill diagnoses. It also covers inaccurate or missing conversions, tracking lag and poor lead quality, so her complaint that many leads are weak belongs here too.

Next she needs something that colleagues can review. With an audit of the account already in hand, she uses `google-ads-action-plan`, which turns a Google Ads audit into an optimization plan that is prioritized and ready for review. The plan includes evidence, owners and guardrails.

Suppose one proposed change is uncertain enough that she wants to test it. The skill `google-ads-experiments` designs a Google Ads experiment, covering the test split, the decision threshold, guardrails and conversion lag. When results arrive she can return to the same skill, because it interprets experiments as well as designing them.